**Do two AI tools make the same mistakes?**

Whether the errors and strengths you observed in one AI assistant also show up elsewhere is something you can check directly. Keep the subject unchanged, ideally one familiar enough that you spot mistakes right away, and take it to another model or platform. Matching or differing results then become visible side by side. For someone who started with Claude or any other assistant, this is the stretch goal of running the topic through a second AI tool.